**Memory in Claude Managed Agents: Design and Rationale**

Anthropic announced built-in memory for Claude Managed Agents and released it in public beta on the Claude Platform. Its purpose is to let agents learn from every session.

Anthropic calls the feature an "intelligence-optimized memory layer" and describes it as balancing performance with flexibility. According to the company, the layer is optimized against internal benchmarks for a particular kind of agent: one that runs for a long time, improves across sessions, and shares what it has learned with other agents.

The central design choice follows from an observation about tools. Anthropic found that agents are most effective with memory when it builds on tools they already use. Memory on Claude Managed Agents therefore mounts directly onto a filesystem. Claude can then rely on bash and code execution, the same capabilities that make it effective at agentic tasks, when it works with what it has remembered.

Anthropic also reported an effect on the quality of what gets saved. With filesystem-based memory, the models it called "our latest models" in the announcement, without naming versions, showed two behaviors. They saved memories that were more comprehensive and well-organized, and they were more discerning about what to remember for a given task.